**Q: Germany, France, Belgium: what does privilege-log-review say about in-house counsel there?**

The privilege-log-review skill in Anthropic's claude-for-legal repository (litigation-legal plugin) handles Germany separately from the other two. It describes the German Syndikusanwalt as having a hybrid status. Privilege turns on the capacity in which the lawyer was acting and on whether the communication falls in the "advocate" or the "employee" role, and the skill adds that post-2016 registration rules changed the analysis. For France, Belgium and some other EU countries, it warns that in-house lawyers may not be members of the bar and that their communications may have no privilege at all.